**Q: I'm pretty new to this and I've got an Unreal project where I'd like to add Zoom meetings. My plan was to integrate the Zoom Meeting SDK first and sort out engine versions if something breaks. Is that a reasonable order?**

The order should be reversed, according to the partner-built Zoom plugin for Claude in anthropics/knowledge-work-plugins. Its Unreal Meeting SDK versioning reference lists this as the first compatibility practice: "Validate Unreal engine version compatibility before SDK integration." The check on the engine version comes first, and the integration work follows. As a point of comparison, the local package that the reference observed was `v6.1.5.43366`, recorded against Unreal Engine `v5.4.3`.